**Self-check: five short problems on Claude API tool setup**

The first three problems involve the MCP connector, a beta Messages API feature that lets Claude call a remote MCP server's tools. The last two involve `input_examples`, the array of sample inputs that a tool definition can include.

**1. Is `"name": "Sales & Ops (EU)"` a safe entry in `mcp_servers` for Claude Sonnet 5.6?**
No. Spaces, the ampersand and parentheses fall outside the permitted ASCII letters, digits, hyphens and underscores, and such a name can return a 400 on Claude Sonnet 5.6 and Claude Opus 5.6. A short name works: `{"type": "url", "url": "https://example/sse", "name": "sales-ops"}`, with `authorization_token` as an optional extra.

**2. A server exposes forty tools and Claude should get three. Which fields apply?**
Put `"default_config": {"enabled": false}` on the `mcp_toolset` entry for allowlist mode, then override the three tools in `configs`, whose keys are tool names. Neither field is required otherwise.

**3. An app adopts beta `mcp-client-2026-09-15` and prints `content[0]`. What needs fixing?**
Assistant messages now hold `mcp_tool_listing` blocks, which that code must skip. The blocks still travel back to the API in later requests.

**4. The API accepted a tool whose schema uses `pattern`. Are its examples valid?**
That is unproven. An invalid example normally triggers a 400, but the API may not check such a schema, so the application validates each example against `input_schema`.

**5. What do four flat examples cost, and what do they teach?**
They add about 400 prompt tokens at roughly 100 each, and nested examples would run near 200 each. They show Claude formats, nested structure and when to include optional parameters.